**Helm and Docker Compose compared: giving an MCP tunnel its forward proxy address**

A Claude Enterprise MCP tunnel learns where your HTTP forward proxy is from one environment variable, `HTTPS_PROXY`, set on two components: the setup component and the tunnel client. If you haven't yet written the install's own files, skip this step. A new install does its forward proxy preparation before the Helm or Docker Compose setup begins.

Some rules are shared by both methods. The address begins with `http://`. `HTTP_PROXY` stays unset, and `NO_PROXY` is unnecessary because only connections to Anthropic go through the forward proxy. Where the proxy demands credentials, a rule that lets the stack pass without them is the preferred solution.

| | Helm | Docker Compose |
| --- | --- | --- |
| Files needed for a running stack or failed setup | `values.yaml` | `docker-compose.yaml` and `.env` |
| Setup component | `setup.extraEnv` | New `environment` key on `setup` |
| Tunnel client | `tunnel.client.extraEnv` | Existing `environment` key on `tunnel-client` |

On Helm, merge these values and reuse keys that already exist, such as `tunnel`:

```yaml
setup:
  extraEnv:
    - {name: HTTPS_PROXY, value: "http://proxy.example.corp:3128"}
tunnel:
  client:
    extraEnv:
      - {name: HTTPS_PROXY, value: "http://proxy.example.corp:3128"}
```

The pod spec and the Helm history both store that address, so it must contain no credentials. Argo CD users turn off automated sync on a running stack until the result is verified.

On Docker Compose, each of the two services gets this line under `environment`:

```yaml
HTTPS_PROXY: http://proxy.example.corp:3128
```

If you deleted the `setup` service to use your own server certificate, only `tunnel-client` needs the line.